# Worked example: cleaning up a large workbook with Claude in Google Sheets

Priya has a sales workbook with twelve tabs and wants the date formats standardized. She uses Claude for Google Workspace, the beta sidebar for Google Docs, Sheets, and Slides on Pro, Max, Ultra, Team, and Enterprise plans.

**The first request is too big.** She asks Claude to fix all twelve tabs at once, and the task halts with "Exceeded maximum execution time." Google caps a single extension operation at six minutes. Priya could ask Claude to continue, or she could split the job. She splits it: "Standardize the dates on the January tab only," then February, and so on. In Slides, a comparable step would be ten slides at a time.

**One tab can't be read.** Claude reports that it cannot read the tab named Orders. That tab is a Connected Sheet, with live data backed by BigQuery. Priya selects Data, Data connectors, Extract, which copies the rows into a regular tab, and asks again about the new tab.

**She answers email while Claude works.** Switching to another browser tab is fine. Closing the sidebar or the spreadsheet's own tab would stop the task, so she leaves both open until Claude finishes.

**An edit needs reversing.** On the March tab she decides that she preferred the earlier format. Each change Claude makes is an ordinary edit in the file's history, so Undo takes back the most recent one. Had she wanted to go back further, she would have opened File, Version history, See version history and restored an earlier version.